**Where the underscore accessors went on Java messages (Claude API, SDK v3)**

Upgrading to v3 of the Claude API Java SDK (API version `2026-10-21`) affects message-reading code unevenly. Calls to `role()` stay as they are. Calls to `content()` yield a `MessageContentParam`, while beta code receives an `Optional<BetaMessageContentParam>` and must allow for an empty value from a system message without content. Calls to `_role()`, `_content()`, or `_additionalProperties()` move off `MessageParam` and onto the class for the message's role, obtained with `asUser()`, `asAssistant()`, or `asSystem()`.